**A colleague wants our Agent Skill to write a plan file and run a checker script on it before doing anything. That feels like ceremony. What do we really gain?**

Your colleague is describing plan-validate-execute, where Claude drafts a structured plan and a script validates it ahead of execution. It pays off in four ways:

- **Early detection:** Validation exposes problems before any change is applied.
- **Machine verification:** A script gives an objective check of the plan.
- **Reversible planning:** Claude can revise the plan repeatedly while the original files stay untouched.
- **Clear debugging:** Error messages identify the specific problem.

In a PDF form Skill, for instance, a bad field name gets caught and corrected in `changes.json` while the PDF is still intact.